**Claude Desktop 18.19841.0 and HIPAA-ready migration status**

Claude Desktop 18.19841.0 and later, in a HIPAA-ready organization, doesn't leave the `skills`, `plugins`, and `marketplaces` steps in the `pending` list of `history-import-status.json`. That file tracks each user's migration from a cloud provider to Claude Enterprise, and `pending` names the steps that haven't run. On earlier versions, the entry stays `in_progress` with `skills` pending, and `plugins` and `marketplaces` can be listed too. Such an entry counts as finished as long as `pending` has no other steps.